**Q: We run scheduled tasks overnight in Claude Desktop on 3P. What happens if one hits an MCP tool that needs approval and nobody's awake? And how is that different from blocking the tool?**

In the `toolPolicy` of a `managedMcpServers` entry, the value `ask` makes every call to that tool need approval. For a scheduled task in the Claude tab, the wait is limited: after two hours, the task skips unapproved calls. An overnight task that relies on an `ask` tool may therefore go without those calls.

The value `blocked` removes the tool, so there is nothing to approve. With example tool names:

```json
"toolPolicy": {
  "post_report": "ask",
  "purge_records": "blocked"
}
```